Priya maintains a logistics codebase with its own build scripts and staging hosts, and she runs Claude Code through Amazon Bedrock. She works in auto mode, the permission mode that relies on a safety classifier, and she has been keeping a notes file about her setup because she wants that mode to understand where it is working.

The command for this is `/auto-mode-setup`, which Claude Code 2.1.304 added on October 19, 2026. It is a guided setup: it reads the project and recent sessions, and uses them to teach auto mode about the environment. The same release made it available on Bedrock, Vertex, Foundry, the Claude apps gateway and sessions with telemetry disabled, so her Bedrock sessions are covered. Priya can confirm her version in the terminal with `claude --version`, then type this in a session in her project:

```
/auto-mode-setup
```